**Appending to an existing workbook needs an explicit request**

If a workbook already exists when a headless run produces a new financial model, the new model is not added to it by default. Appending is permitted only when it has been explicitly asked for; otherwise each file holds a single model. This one-model-per-file rule comes from xlsx-author, the skill in Anthropic's financial-services GitHub repository that the earnings-reviewer plugin carries for writing Excel files to disk.